The comparison matrix in the plugin-dev toolkit's MCP (Model Context Protocol) server types reference sets out transport, direction and state for Claude Code plugins. stdio, which runs a local server as a child process, has a process transport and is bidirectional. SSE (Server-Sent Events) uses HTTP/SSE and runs server→client. HTTP is request/response over HTTP. WebSocket uses the WebSocket transport and is bidirectional. stdio, SSE and WebSocket are stateful, and HTTP is stateless.